**Q: Is every part of Claude's thinking feature HIPAA eligible, or are some pieces carved out?**

One piece is carved out. Thinking, the reasoning that Claude does before it answers, is HIPAA eligible on the Messages API endpoint `/v1/messages` when used with `thinking`. The exception is thinking titles, which let an app show a short status line while Claude thinks. Those aren't HIPAA eligible.

The platform enforces the exception. Thinking titles have a beta header, `thinking-display-titles-2026-12-01`, and a request from a HIPAA-enabled organization that includes this header returns a 400 error. Such an organization can use thinking itself on `/v1/messages`, but it has to leave thinking titles and their header out of its requests.